**Connection failed** appears in the Claude Console when the check of a customer-managed encryption key (CMEK) on Claude Platform doesn't pass. You start that check by clicking **Verify** next to the key, such as an AWS KMS key, in the **Encryption keys** list. For fixes, see the Troubleshoot CMEK guidance. A check that passes shows **Connected** instead.